No code is needed, the operations manager of a grant-writing assistant hopes, to register the encryption key that a charity client created. She is an Organization Admin on Claude Platform and has already confirmed that the key's cloud account is the charity's.

The Claude Console handles this for Enterprise Frontier Safeguards (EFS). On the Data retention page (https://platform.claude.com/data-controls/retention), she follows **Add key** under **Encryption keys** and selects **Use this key exclusively for one of your customers**.

If that checkbox doesn't appear, she should not carry on without it. She closes the dialog box and has the key added with the Admin API instead, where the request sets `user_profile_id` to the charity's user profile ID. During the beta, she talks to her Anthropic account team before registering the key by either route.